Henrik runs a secondhand bookshop and wants Claude to build him a stock tracker with one saved entry per book. He has about 18,000 titles now and expects 30,000 within two years, so he needs to know whether the tool will hold them.

A Claude artifact, which is a tool or page that Claude builds beside the chat, can store data between sessions. By default, one artifact can store up to 100 MB of data and 25,000 documents, whichever it reaches first. A document here means a saved record.

With one record per book, Henrik's 18,000 titles are under the record limit, provided they total no more than 100 MB. At 30,000 he would pass the 25,000 limit even if the entries were tiny. Storage is available on Pro, Max, Ultra, Team, and Enterprise plans, on web and Claude Desktop. Legacy artifacts, made before September 16, 2026, have a 20 MB limit.